Resending Claude's earlier reasoning doesn't guarantee that it gets used. The preceding content matters, meaning `system`, `tools` and each prior message. So does the model now answering, since cross-model reading works for certain pairs only; Claude Opus 5.5, for one, can't read blocks from Claude Fable 5.1. With some models, the account matters as well. These are the ties that a thinking block has on Claude models with preserved thinking.